Between appointments, a real estate agent types a pricing question to Claude and ends with "quick version, I'll look into it myself tonight." Pricing estimates might otherwise earn a nudge, the 2-3 short follow-up questions described in the discernment-nudge skill from Anthropic's anthropics/skills repository. The skill tells Claude to skip it when the user asked for the quick version or said they'll do their own checking. Its sample phrases include "Just the headline" and "skip the caveats." Such a user has explicitly opted out of the scaffolding, and a nudge would override that preference, which the skill says lands as paternalistic. The instruction is to respect the request: "give them what they asked for and stop."